**We already run an LLM gateway for other apps. Can Claude Code use it, and could we route it to some non-Claude models while we're at it?**

Claude Code can use an LLM gateway or API gateway that your organization already operates, in place of Claude apps gateway, Anthropic's own self-hosted option. Two caveats apply. First, Anthropic does not endorse, maintain or audit gateway products from other vendors. Second, the routing idea is unsupported: Anthropic doesn't support sending Claude Code to non-Claude models through any gateway, whichever product you choose. Your existing gateway is a valid path from Claude Code to Claude models, and that is the use to plan for.